**Q: I gather that tidying whitespace in the CoCounsel plugin in claude-for-legal is generally OK, but rewording it isn't something I can just do. Have I got that right?**

You have. CoCounsel lives under `external_plugins/` in anthropics/claude-for-legal, and plugins in that directory are built and maintained by their vendor. The repository's CLAUDE.md tells contributors not to alter vendor-authored content without checking with the vendor first, and it points to README.md for the policy. Whitespace normalization and formatting are usually fine. The reason given is that the vendor lands its changes through pull requests rather than mirroring a fork.